The protocol state boundary is one of three boundaries used by the Early Reachability Audit in the Claude Security plugin for Claude Code. A path is early against it when the protocol allows a message type only after some transition, yet the implementation processes that message sooner. The transitions given as examples are version agreed, keys exchanged, channel opened and session bound.